Cycle 3 of the StockPilot workshop, an exercise in decomposing an inventory-management agent, leaves the attendee with a choice of subagent approach. An attendee may have gone with `callable_agents`, with `spawn_subagent`, with `inline`, or with something else. Those options accompany the first question Claude asks at submission time, and they come from the `submit-solution` skill in the anthropics/cwc-workshops GitHub repository.